Log analysis, as described in Anthropic's October 2025 article "Fix software bugs faster with Claude," means using tools like Splunk or ELK to correlate error messages across services and follow request flows. The article says this works when error messages clearly point to the problematic code and the logs carry enough business context. It names two limits: production systems generate massive log volumes that need domain expertise to parse, and stack traces show where code failed, not why validation rules triggered or what external services returned.